**I'm not a programmer, and I've never touched a market data API in my life. My guess is that I'd have to learn Twelve Data's endpoints before its Claude connector is any use to me. Am I right?**

No, you can skip that step. The Twelve Data connector for Claude is built for plain-English requests, and its marketplace listing says "no API knowledge needed." You describe the data you want, and the connector handles three things automatically: it selects the right endpoint (the part of the API that serves that kind of data), it builds the parameters for the request, and it returns clean results. A request for a stock's historical prices, for example, can be written as an ordinary sentence, with the choice of endpoint and parameters left to the connector.